**Q: If my retriever returns two correct chunks for a query, do both of their positions count toward MRR?**

No, only the first one counts. The Claude Cookbook's retrieval augmented generation (RAG) guide computes Mean Reciprocal Rank (MRR) as (1/|Q|) × the sum of 1/rank_i across all queries, where |Q| is the number of queries and rank_i is the position of the first relevant item for query i. Correct chunks at positions 2 and 3 therefore give that query 1/2, the same as a lone hit at position 2.

The guide's Python helper returns as soon as it meets a correct link, and gives 0 if none appears:

```python
def calculate_mrr(retrieved_links: list[str], correct_links: set[str]) -> float:
    for i, link in enumerate(retrieved_links, 1):
        if link in correct_links:
            return 1 / i
    return 0
```